Followed by a URL, the `managed-agents-onboard` subcommand of `/claude-api` skips the interview for Claude Managed Agents, Anthropic's hosted agent service:

```
/claude-api managed-agents-onboard https://...
```

The web page at that address replaces the interview as the basis for onboarding. With no argument at all, the same command asks the developer to describe the agent instead.